**We already added the Legal plugin to Claude, and it has /triage-nda. Doesn't that make a custom NDA skill redundant?**

They do different jobs. The Legal plugin's `/triage-nda` skill sorts an incoming NDA by how much review it needs, classifying it as GREEN (likely standard), YELLOW (counsel review), or RED (full legal review). A skill that you save yourself, such as one named `nda-first-review`, runs the steps of your own playbook, captured from a review you did and corrected with Claude. A skill teaches Claude to do one task your team's way. Triage tells you how much attention an agreement calls for, and your saved skill produces the first review following your process.